**Q: I assumed every user has to sign in before Claude Desktop can pull our bootstrap configuration, even if we send service-account headers. Is that right?**

Not in every setup. As of Claude Desktop v1.32885.1 (2026-08-18), in third-party (3P) deployments, the headers could stand alone. When `bootstrapHeaders` (static headers) or `bootstrapHeadersHelper` (an executable that prints headers as JSON) was set and no `bootstrapOidc` provider was configured, the headers counted as sufficient authentication for the bootstrap configuration fetch. No per-user sign-in was required for that fetch.

Both conditions matter: one of the header keys set, and `bootstrapOidc` absent. There was also a precedence rule. When a per-user sign-in bearer was present too, it still won on the `Authorization` header over the value from your settings.